A product manager uploads a DOCX specification to Claude and asks whether the interface mockups match the written requirements. Claude has the requirements but can't comment on the mockups pasted into the document.

From any non-PDF document, such as DOCX, ODT, RTF or EPUB, Claude extracts only the text. Images embedded in those files can't be read or interpreted.

She has two ways to get the mockups in front of Claude. One is to attach them to the chat as separate image files in JPEG, PNG, GIF or WebP. The other is to save the specification as a PDF, since Claude analyzes both text and visual elements in PDFs of 100 pages or fewer.